**Anthropic's service account and its roles on a CMEK key**

`anthropic-cmek-client-us@gcp-anthropic-cmek-clients.iam.gserviceaccount.com` belongs to Anthropic and is the principal given access when a Google Cloud KMS key is set up as a customer-managed encryption key (CMEK) for Claude. It holds two roles on the key: `roles/cloudkms.cryptoKeyEncrypterDecrypter` and `roles/cloudkms.viewer`. No address that arrives by email or chat may ever stand in for it.